Devon handles IT for a parent company on a Claude Enterprise plan and for a subsidiary on a Team plan. Two tickets arrive. An Enterprise employee can't turn a Claude-made dashboard into a desktop program at all. A Team employee managed to do it, but the resulting tool can't rename files on her disk.

Both tickets come from the defaults for Install as app, the Claude Desktop beta feature that installs an artifact as an app with its own window and icon.

On Enterprise plans, the entire feature is off until an owner turns it on in Organization settings > Artifacts. On Team plans, the feature is on by default, but the highest permission tier, full access to the computer, is off until an admin enables it. Full access lets an app run programs and read, change, or delete files without asking each time.